**Q: I'm an international student, and I'm not sure which countries Anthropic's Claude campus programs cover. Who is eligible?**

Students anywhere in the world can apply to any of Anthropic's Claude campus programs. There is one caveat about selection: the Grad program (Claude Campus Conversations, for master's students) and the PhD program (Claude Science workshops, for PhD students and postdocs) may select from a smaller pool of schools during the initial pilot period. Two personal requirements apply to participation. You must be 18 or older, and you must have work authorization in your country of study. For an international student, that means authorization in the country where you are enrolled.